`failed` is the result that an Outcome loop in Claude Managed Agents (beta) returns when the `description` and the `rubric` of the `user.define_outcome` event contradict each other. The description instructs the writer agent and the rubric instructs the grader, so the two should agree on where the artifact is located and what format it takes. One such conflict is a description asking for inline output while the rubric grades a file at `/mnt/session/outputs/`. The loop returns `failed` there instead of thrashing.